When the claude.ai copy of a proposal generation Skill differs from the copy uploaded to the Claude API, someone has to decide which content is correct. Custom Agent Skills do not sync across surfaces, so the platform will not reconcile the two. The recommended answer is to keep the authoritative files in one place: the Skill's directory, with its `SKILL.md` and any bundled files, stored as a tracked folder in Git, which then acts as the single source of truth.